Of the twelve agents behind a car-rental support tool, four were given a session advisor after the move to self-hosted Claude Managed Agents 0.20.0. An unrelated problem now forces a return to the earlier release, and the developer is drawing up a list of what would break.

Those four agents belong on the list. The old release can't start sessions for an agent that has a session advisor. Before redeploying, which means running the old release on the already migrated database, the developer removes the advisor from each agent that has one.

Timing matters: the removal has to happen while 0.20.0 is still running, ahead of stopping the servers. A redeploy keeps every database record, so the four agents would otherwise come back with their advisors still attached. The eight agents without an advisor need no change on this point.